**Building an agent toolset that works on any provider**

When an agent must behave the same on the Claude API, on `bedrock`, `vertex` or `foundry`, or behind your own model gateway, choose tools whose availability doesn't hinge on the inference provider. Self-hosted Claude Managed Agents offers three such kinds, each supported with every provider: custom tools, MCP tools, and the tools that your workers run.